Finding out what an organization has already written about a legal question means looking through internal memos, prior analyses, playbooks and precedent, earlier emails, team chat discussions, and related contracts or clauses in a contract lifecycle management (CLM) system. Anthropic's legal plugin has Claude take the user's query, search those places where they are connected, and combine what it finds into a structured brief. The command is `/brief topic [query]`, one mode of the `/brief` skill in anthropics/knowledge-work-plugins.